**Haiku 4.5 in the Claude Code model selector and `ANTHROPIC_DEFAULT_HAIKU_MODEL`**

Haiku 4.5 joined the Claude Code model selector in version 2.0.17 on October 15, 2025. Selecting it automatically used Sonnet in plan mode and Haiku for execution, an arrangement called SonnetPlan that was the default. The third-party platforms Bedrock and Vertex were an exception at that time: they were not upgraded automatically, and users there could upgrade manually by setting the `ANTHROPIC_DEFAULT_HAIKU_MODEL` environment variable.